Bug reports for an open-source knitting-pattern generator arrive from dozens of machines, and the maintainer keeps asking users to dig through folders to find which copy of the Claude library they have. The answers are often wrong.

The Anthropic Python SDK reports its own version at runtime. One line, run inside the same Python environment as the generator, prints the version that the process is actually using:

```python
import anthropic

print(anthropic.__version__)
```

The maintainer adds this to the tool's startup output, so every report carries the number. It helps in two ways. It shows whether a user who claims to have upgraded is still running an older release. And since the SDK's major version (the first number) determines which Claude API version the requests use, it also tells the maintainer whether the user is on 2.0.0, the first release with `2026-10-21`, or something earlier.